A sales manager at a software company has stalled. He believes that bringing in an AI tool means redesigning how his whole team works all at once, and the size of that change keeps him from starting.

Anthropic's guide "Deploying Claude across your organization" describes something smaller in its account of Claude Cowork adoption. Of the teams it covers, it says: "The teams in this guide didn't transform how they work in a single step. They each took one, then kept going."

The guide's own arc suggests where that first step lies. It reports that adoption began by connecting Claude to real work and getting one deliverable back, and only afterward moved to encoding what worked as a skill and sharing it. The manager can pick one real task for Claude Cowork, get that result, and continue from there.